# Comparing Tool Coverage in the Linear Connector for Claude

The Claude marketplace listing for the Linear connector names 22 tools, the operations that the connector provides for working in Linear. They span issues, issue statuses and labels, comments, cycles, documents, projects, teams, users and documentation search. Coverage differs by subject, and the verb at the start of each tool name shows how. This comparison sets five subjects side by side.

| Subject | `list_` | `get_` | `create_` | `update_` | `search_` |
|---|---|---|---|---|---|
| Projects | `list_projects` | `get_project` | `create_project` | `update_project` | none |
| Comments | `list_comments` | none | `create_comment` | none | none |
| Cycles | `list_cycles` | none | none | none | none |
| Documents | `list_documents` | `get_document` | none | none | none |
| Documentation | none | none | none | none | `search_documentation` |

Projects have the widest coverage of the five, with four tools that use the list, get, create and update verbs. Comments have two tools, one for listing and one for creating. Documents also have two, but theirs are a list tool and a get tool. Cycles appear in a single tool name, `list_cycles`, and documentation search likewise has one tool, `search_documentation`.

These five rows hold ten tools. Across all 22 in the listing, ten names start with `list_`, six with `get_`, three with `create_`, two with `update_` and one with `search_`.